Effort and `budget_tokens` do different jobs on a Claude API request that uses extended thinking, the deprecated fixed-budget setting for earlier models. The budget sets the depth of thinking, so it's the value to change when adjusting effort (`output_config.effort`) leaves the thinking as it was. On Claude Opus 4.5 (`claude-opus-4-5-20251101`), effort shapes the whole response and works together with the budget. One caution applies: changing `budget_tokens` in the middle of a conversation makes cached messages miss.